**Letting Claude edit Claude Code settings files again**

Restoring Claude's ability to edit settings files in Claude Code takes two steps: find every settings file that contains the blocking key and take the key out of each one, then restart Claude Code. A person who just wants one value changed can skip all that and edit the file by hand. The key in question, which blocks writes outside the working directories and with them Claude's writes to settings files, is `permissions.blockWritesOutsideWorkingDirectories`.